Working out which day falls 177 days after January 1, 2050 is date addition, and the Claude Academy course "Building with the Claude API" notes that Claude isn't perfect at that kind of calculation. A reminder system depends on the resulting date, so an application built on the Claude API hands the arithmetic to a tool. Claude requests the calculation, the application runs a function, and the answer comes back as a tool result. In the course's Python example, the tool that does this job is `add_duration_to_datetime`.